**Finding an agent's skill folders**

When a Terraform configuration needs to see which folders of skills a Managed Agents agent on Amazon Bedrock has available, it will meet two kinds of description. One covers a folder in S3 and is named `s3_mount`; the other covers an absolute folder path and is named `sandbox_path`. Both are read-only nested attributes of the `skills` list, which the public-beta Anthropic Terraform provider returns from its `anthropic_beta_bedrock_agent` data source.

```
skills (Attributes List): s3_mount, sandbox_path
```